An interpreter check belongs early in any plan to move a Claude API integration off the 0.x Python SDK. If the project still declares or runs Python 3.9, it is below what the next major version allows, and that has to be raised. Python 3.10 and newer meet the requirement, since 3.10 is the minimum that the `anthropic` package set with its 1.x release.